When a labor rate or another commercial rate turns up in a file that a plant has dropped in, Claude for Manufacturing handles it under the Step 10 rules for rates. It appears a single time, in the approval draft's internal rates section and nowhere else, attributed to the file by name, and it is not written until the user says yes. One document is also too little to establish the plant's vocabulary or capability, which takes two consistent sources or a question to the user. Both limits belong to Step 2 of the `onboarding` skill.